**Q: If my search pulls the most relevant chunks, Claude has everything it needs to answer, doesn't it?**

Not necessarily. In Retrieval Augmented Generation (RAG), documents are split into chunks and only the ones judged relevant to a question go into the prompt. A known pitfall is that those retrieved chunks might not contain all the context Claude needs. Suppose a question about a financial report retrieves the Risk Factors chunk, while a detail needed for the answer sits in the Balance Sheet chunk, which was not retrieved. That detail never reaches Claude. Treat missing context as one of the challenges to manage when you build a RAG system, alongside chunking and search.